Extracts, lookups, conditionals and response mapping are the elements involved when a user builds a field mapping on the Celigo platform with Mapper 2.0 / Transformation 2.0. The Celigo plugin in the Claude marketplace includes a slash command dedicated to constructing such a field mapping across those elements. It is called with:

```
/celigo-mapping
```